**The jq lines in log-wrapper.sh**

log-wrapper.sh, Anthropic's example script for debugging Claude Code hooks (shell commands triggered by session events), uses jq to extract two fields from the JSON that a hook receives on stdin. It reads `tool_name` into `TOOL` and `hook_event_name` into `EVENT`. Both filters end in `// "n/a"`, so a field missing from the input is logged as "n/a". The variable `$INPUT` holds the captured stdin.

```bash
TOOL=$(echo "$INPUT" |
 jq -r '.tool_name // "n/a"')
EVENT=$(echo "$INPUT" | jq -r '.hook_event_name // "n/a"')
```